**The `agents` field in a Claude Code plugin manifest**

In `plugin.json`, the manifest of a Claude Code plugin, `agents` names additional directories or files that contain agent definitions. Its format matches the `commands` field: a string or an array of strings. The default value is `["./agents"]`.

```json
{
  "agents": "./specialized-agents"
}
```

According to the plugin-dev manifest reference, the field serves to group agents by specialization, to separate general-purpose agents from task-specific ones, and to load agents from plugin dependencies.